`claude_insights_report_sharing_updated` records, in the Claude Compliance API feed (`GET /v1/compliance/activities`), a change to who a Smart Report is shared with. A Smart Report is an aggregate analysis of organization usage. The change is made by an organization admin or by the delegate who ran the report, a member allowed to run reports on a limited scope. Sharing covers which organization members may open the report by link and whether they may open the rendering that attributes findings to individual members.